Inconsistent event callbacks in a Zoom Video SDK React Native app prompt three questions about the listeners, the functions subscribed to SDK events. Were they attached before joining, where the app allows it? Do several screens subscribe duplicate listeners? Does the app unsubscribe or clean up when a component unmounts? Early registration, no duplicates and cleanup on unmount are the remedies that the Zoom plugin for Claude recommends in its "Common Issues" guide, in the anthropics/knowledge-work-plugins repository.